Wei, a platform engineer at an energy retailer, is sketching how Claude's warehouse queries travel from a team channel to Snowflake. On his whiteboard he has placed the access token inside the sandbox that Claude works in, as he would with an environment variable in one of his own containers.

His sketch needs correcting for Claude Tag. With the Snowflake connector, a component called the Agent Proxy injects the credential at the network boundary, outside the sandbox. The token is added there when the connector calls Snowflake's HTTP API.

For setup, Wei enters the programmatic access token in the connect form's **Claude's programmatic access token** field and puts the account's host in **Allowed websites**. The form is under **Organization settings > Claude Tag > Claude's connectors**, after clicking **Add** and selecting **Snowflake**.